`Microsoft Entra ID refused the sign-in (AADSTS7000218)` is a message that Claude Code shows during in-app Entra ID sign-in with the `device-code` flow, in which the developer enters a code on Microsoft's page in the browser. That flow requires **Allow public client flows**. To fix the error, the admin opens the Entra app registration and, under **Authentication**, sets **Allow public client flows** to **Yes**.